**Restricting the sites an agent can search or fetch**

To restrict an agent's web searches and fetches in the Claude Managed Agents beta, look in three places. One is the domain list on the tool. Another is the Claude Console, which holds the organization's web search and web fetch settings. The third, the environment's allowed hosts, applies when the cloud environment is `limited`. All three bear on `web_search` and `web_fetch`, tools that execute on Anthropic's servers while `bash` executes in the sandbox.